**Lovable MCP Server: project tools**

The Lovable MCP Server is a Claude marketplace connector whose stated job is to let users create, iterate on, inspect, and deploy Lovable projects, meaning apps built with Lovable. Its project tools include:

- `list_projects`
- `get_project`
- `create_project`
- `deploy_project`
- `remix_project`
- `list_template_projects`
- `list_library_projects`

The last two are additional listing tools, named for template projects and library projects.